**Do I really have to upload anything? I figured I could just tell Claude I want to practice my consulting case and it would take it from there.**

For practice materials tailored to your case, yes, you need to upload it. The case material itself is the required context, for example a PDF of the practice case problem.

With the file in hand, Claude can analyze the case, locate the relevant data points in it, and build the tools you need to practice effectively. So attach your practice study files first, and then ask Claude to set up the exercise around them.